A validation script that Viktor wrote for storage identifiers passes on most of his workspaces but rejects one that runs through Claude Platform on AWS. The rejected value looks like an S3 bucket ARN instead of the prefixed ID that he expected.

His script needs to accept two forms. In the `anthropic_beta_workspace` data source of the Anthropic Terraform provider, both `safeguards_storage.external` and `transcripts_storage.external` under `inference_data_privacy` hold a read-only `external_storage_id` string. This is the External Storage ID, which starts with `estrg_`. Through Claude Platform on AWS, storage whose `provider_config.type` is `aws` has its bucket ARN as its ID instead:

```
arn:<partition>:s3:::<bucket_name>
```

In that pattern, `<partition>` is the partition of the bucket's region. Terraform reads `inference_data_privacy`, and so either ID, only if `efs-2026-10-01` is in `betas`.